Rolling truncation, where an application removes old messages as a chat grows, invalidates the `thinking` blocks after the cut on Claude Fable 5.2 and other preserved-thinking models. A developer can have the Claude API accept such requests by letting it discard the stale blocks. The truncation still happens, the reasoning is gone without a visible failure, and Claude works it out again, possibly with more output tokens. The opt-in behavior behind this trade is `drop_block`, and it removes the 400 error while leaving the cause in place.